**Reference cards: identifiers added or changed in Claude Code 2.1.326**

Claude Code is Anthropic's agentic coding tool for the terminal. The cards below pair an exact name from version 2.1.326 with the place where it applies and its effect.

**`OTEL_RESOURCE_INCLUDE_HOST`** applies to OpenTelemetry. Added in 2.1.326, it puts two values, `host.name` and `host.id`, into the resource attributes. Its default is off.

**`overflowX="scroll"`** applies to a mod's `Box`. It was added in 2.1.326.

**`maxLines`** and **`wrap="clip"`** apply to a mod's `Text`. Both arrived in the same release as the `Box` addition, so the three split one to `Box` and two to `Text`.

**OSC 7501** identifies the Program Status Protocol, through which a session's status is reported. Version 2.1.326 improved these reports in two ways. They now list three kinds of activity: background commands, monitors and MCP tasks. A session that is waiting on any of them now shows as working, where it used to show as done.

**`browser_batch`** is a call in Claude in Chrome. A long call is now given 150 seconds to answer, up from 90, so that fewer finished results are lost.

**`esc to stop`** is a footer hint added in 2.1.326. It appears in a subagent's view where pressing Esc would stop that subagent.